The Python-specific best practices in Anthropic's mcp-builder skill (anthropics/skills repository) open with three rules on typing and validation for MCP servers. Type annotations should always be included for function parameters and return values. Clear Pydantic models should be defined for all input validation. Manual validation should be avoided, with Pydantic handling it through constraints such as `min_length` or `ge`:

```python
class UserSearchInput(BaseModel):
    query: str = Field(..., description="Search string to match against names/emails", min_length=2, max_length=200)
    limit: Optional[int] = Field(default=20, description="Maximum results to return", ge=1, le=100)
```